Three departments at one agency want to start using an AI desktop application, and the budget officer worries that one of them will use up the money before the others begin. He also wants to see who is using it and how. Claude for Government Desktop puts these controls with administrators, according to Anthropic's July 7, 2026 announcement of the public beta of Claude Code and Claude Cowork in that product. Administrators can set defaults. They can allocate spending across departments and control it, which addresses his concern about dividing the funds. They can also track usage in two ways, per user and per model, so the agency can see consumption by person and by the model used. His next step is to work with the agency's administrator, since these abilities belong to that role.